# How to deploy a Claude Code mod from a local directory and run it first

These steps install an organization's mod, a plugin that runs code inside Claude Code, from a marketplace directory on each user's machine.

**1. Place the marketplace.** Have device management copy the directory to the same path everywhere, and make it and every directory above it writable only by an administrator. The marketplace manifest must list the plugin by a relative path. Settings delivered from the claude.ai admin console can carry the keys below but can't put the directory on a machine.

**2. Write `managed-settings.json`.**

```json
{
  "extraKnownMarketplaces": {
    "acme-tools": {
      "source": { "source": "directory", "path": "/opt/acme/claude-plugins" }
    }
  },
  "enabledPlugins": { "acme-guard@acme-tools": true },
  "prependPlugins": ["acme-guard@acme-tools", "sec-default@builtin"]
}
```

`path` is the absolute path of the directory that contains `.claude-plugin/marketplace.json`. `enabledPlugins` switches `acme-guard` on for everyone who receives these settings. Claude Code follows the `prependPlugins` order as written, so `acme-guard` runs first and the built-in guard second, both ahead of users' mods.

**3. Keep `sec-default@builtin` in the list.** Setting `prependPlugins` replaces the default, so omitting that id drops the built-in guard. The guard doesn't belong in `enabledPlugins`.

**4. Verify.** Run `claude --debug` on a target machine and search the debug log for the id. `hooks module acme-guard@acme-tools loaded` with `tier prepend` confirms that the mod counts as the organization's and runs first. With `tier user`, Claude Code is treating it as a user's mod.

Users on these machines can't reorder anything themselves. Claude Code honors `prependPlugins` and `appendPlugins` in `~/.claude/settings.json` only on a machine with no managed settings or `managed-mcp.json` file, and only when the session's credential isn't a Team or Enterprise `/login`. Even there, a user's list orders the user's own mods and neither adds nor removes the built-in guard.